The cim-builder skill, part of the Investment Banking plugin in Anthropic's anthropics/financial-services repository, specifies its deliverables in the fourth and final step of its workflow. The Confidential Information Memorandum (CIM) itself is a Word document (.docx) with professional formatting, and its charts and exhibits are embedded in the document. Detailed financials are delivered in a separate Excel appendix.